# Memo to a Budget Owner: Reading the Forecast for a Claude API Agent

You asked why the forecast for our agent doesn't scale in a straight line with task length, and why the caching line has blanks in it.

**Why longer tasks cost disproportionately more.** Our agent works in turns, and each call to the Claude API carries the conversation up to that point: the system prompt, the definitions of its tools and all earlier turns. Late calls are therefore much larger than early ones. Take a task of 40 turns: its first turn is sent 40 times. Summed over the task, cost rises with about the square of the number of turns, so a task twice as long can cost around four times as much.

**What caching does to the forecast.** Prompt caching reprices that repeated input. The price it moves to, the cache-read rate, is a small fraction of the base input price.

**Why the line is blank for now.** Two inputs have to be looked up before we give you a figure:

- *The cache-read rate.* There is no single value across Claude models, so we need the one for the model we run.
- *The other multipliers.* Our notes list cache writes at 1.25x by default and 2x for the 1-hour duration, and a 50% batch discount. Those were current when written, and we confirm them on the Pricing page before estimating any savings ceiling, which is the most a lever could save.

The figure you receive will be a planning number until measured runs replace it.